A construction scheduler's Python agent tracks jobs where the electrical inspection must come before drywall. She has been spotting that order by searching task text for the word "after".

The Claude Agent SDK for Python has a `TaskUpdate` tool that records such links as data. It patches the task named by `taskId`, the only required field. `addBlockedBy` lists IDs of tasks that now block this one, and `addBlocks` lists IDs that this task now blocks. The remaining optional fields are `status`, `subject`, `description`, `activeForm`, `owner`, and `metadata`.

If `drywall_id` and `inspection_id` hold two task IDs as strings, the input is:

```python
{
    "taskId": drywall_id,
    "addBlockedBy": [inspection_id],
    "owner": "interior-crew",
}
```

In Claude Code v2.1.268 and later, `TaskUpdate` is on by default only for Claude Opus 4.7, Claude Sonnet 4.6, Claude Haiku 4.5, and earlier models. Any other model needs an opt-in.